A tradeoff lever, in Claude API cost optimization, is a change that saves money by giving up some of what the model can do, for example a budget, an effort setting, a model choice or a multi-model architecture. It is always presented with its measured quality cost beside the saving, and it is applied only when the owner of the workload explicitly accepts it. Accuracy is never to be traded for a lower bill silently.